**Turning off subagent progress summaries**

Progress summaries for Claude Code subagents (helper agents that handle delegated work) are produced by requests of their own. One switch stops both the summaries and those requests. It has worked since version 2.1.318, although the release notes announced it later, with 2.1.323 on November 12, 2026. To use it, give the value `1` to `CLAUDE_CODE_DISABLE_AGENT_PROGRESS_SUMMARIES`.

```
CLAUDE_CODE_DISABLE_AGENT_PROGRESS_SUMMARIES=1
```